**Finding a project document's text and file name in the response**

Code that displays a retrieved project document usually wants its text and the name of its file. The Claude API's Compliance API supplies each as a string in the response to `GET /v1/compliance/apps/projects/documents/{document_id}`. A name such as `design-notes.txt` is found in `filename`. The text of the document, for example a heading "# Design notes" followed by two list items, is found in `content`.